**Making every client move through a call the same way**

Amara tests the video features of a remote design-review tool. Her test scripts keep diverging, because the Mac app, the two phone apps, and the Unity viewer each handle the stages of a call in their own way. She would like one model to test against.

The Zoom plugin for Claude addresses this in its guide "Native Video SDK Multi-Platform Delivery". Its second recommended step is to keep the session state machine, meaning the ordered stages a video session passes through, consistent on every platform. The sequence it gives is:

```
init -> join -> media -> leave
```

Aligned session behavior is one of the guide's three stated aims, alongside token auth and upgrade policies, for shipping a single product experience on Android, iOS, macOS, and Unity with the Zoom Video SDK. The guide's checklist still calls for platform-specific session lifecycle docs, so each client documents its own lifecycle.